**Forum thread: "Same code, newer Haiku thinks between tools, older one doesn't"**

**Original post.** My agent calls the Messages API. On Claude Haiku 5.5 I see reasoning appear after tool results with no special setup. With Claude Haiku 4.5 and the same request, I never do. Is one of them broken?

**Accepted reply.** Neither is. What you see on Claude Haiku 5.5 is interleaved thinking, which means thinking between tool calls. That model has Available status, and it is not listed as needing a beta header. The same goes for Claude Opus 5.5 and Claude Sonnet 5.

Claude Haiku 4.5 has Beta status. Beta headers are how Claude Platform gives access to experimental features and new model capabilities before they become part of the standard API, and interleaving on this model is one of those betas. Your request needs two things at once:

1. Extended thinking, which is deprecated.
2. The beta header `interleaved-thinking-2025-05-14`.

One without the other is not enough. Only Claude Haiku 4.5 and Claude Opus 4.5 are named as requiring that header.

**Follow-up from the poster.** So could I use Claude Opus 4.5 the same way? We deploy through a cloud provider.

**Accepted reply.** The two requirements are identical, but check your platform. Claude Models on Google Cloud (Google managed) and Microsoft Foundry (hosted on Anthropic) have both Claude Opus 4.5 and Claude Haiku 4.5 in the beta tier. Microsoft Foundry (hosted on Azure) has only Claude Haiku 4.5 there, so Claude Opus 4.5 is not listed for interleaved thinking on that option.